"A request that adds" and "a request that only removes" are the two categories that decide the response for organizations with restricted changes in the Claude Tag API (beta, Claude Enterprise organizations only). A replacement of a Bundle's repositories or plugins belongs to whichever category describes it, and one that does both is refused whole. Credentials and domain entries are classified differently: adding or updating one always falls under adding, even when the effect is to narrow or block access.